The bootstrap endpoint, from which the Claude Office add-ins (Excel, PowerPoint, Word, Outlook) can get their LLM gateway configuration, also serves as a recovery step. If the gateway rejects a request as unauthorized before the expiry declared in the bootstrap response, the add-in calls the bootstrap endpoint once. It retries the rejected request if the token changed.